**Q: Who bills me when my iOS app calls Claude via the Foundation Models framework? Apple or Anthropic?**

Anthropic does. Usage through Claude for Foundation Models, the beta Swift package that connects Apple's Foundation Models framework to Claude, is charged to your Anthropic account at standard API pricing. Requests go from your app straight to the Claude API, with Apple outside the request path. For that usage to be paid for, your organization needs one of two things: an available credit balance or an active billing method. Check that one of them is in place before you start sending requests from the app.